Enterprise Grid is Slack's structure for grouping several workspaces under one company. The Claude Tag API, a beta offered only to Claude Enterprise organizations, doesn't represent the Grid as a resource and assigns it no ID. Once they're set up, channels receive `slch_` IDs and workspaces receive `slws_` IDs, but the Grid above them gets no equivalent. A Grid does have a Slack org ID, which starts with `E`. That identifier is Slack's own, not an ID in the Claude Tag API.